**Q: Can a hook gate model changes in Claude Code? I returned "ask" outside an interactive session and the switch was simply refused.**

That refusal is expected. A `PreModelSwitch` hook runs before Claude Code applies a model switch that you or a client requested, and it returns the same `permissionDecision` field that `PreToolUse` hooks use:

- `"allow"` lets the switch go ahead.
- `"deny"` cancels the switch.
- `"ask"` has you confirm the switch, but only when you run `/model` in an interactive session.

In every other situation, Claude Code handles `"ask"` as a refusal. If a switch requested outside an interactive `/model` command should succeed, your hook needs to return `"allow"` rather than `"ask"`.